Passwords and access tokens are often necessary for an always-on agent to do useful work, yet the agent does not have to attach them to its own requests. Under the pattern Anthropic recommends, requests leave the agent with no credentials, and a proxy located outside the agent's environment inserts the real values and then passes the requests on. The guide "Building always-on agents" describes this proxy arrangement under the heading of the credential store.